Correlating Zoom Phone call records and coping with fields that have been renamed are two data tasks covered by steps five and six of the lifecycle in the Zoom plugin's `build-zoom-phone-integration` skill, published in Anthropic's knowledge-work-plugins repository. For renamed fields, the skill calls for migration-safe data mapping across v1 -> v2 -> v3. For correlation, it has the integration store three identifiers: `call_id`, `call_history_uuid` and `call_element_id`.